An investment analyst reviewing a new workflow asks exactly which figures get collected before any analysis starts. Step 1 of the portfolio-rebalance-review skill in Anthropic's Claude for Financial Advisors plugin, titled "Pull Performance & Holdings", queries the household's connected portfolio platform for five groups of data:

- Accounts with their registrations (taxable, IRA, Roth, 401k, trust) and market values.
- Holdings with quantity, market value, cost basis and unrealized gain/loss.
- Performance for QTD/YTD/1yr/3yr (quarter to date, year to date, one year and three years) versus the assigned benchmark, net of fees.
- The assigned model or target allocation, and cash balances.
- Recent flows: contributions, distributions and RMD (required minimum distribution) status.

The household is confirmed before this pull begins.